Claude Code changed the mix of work for PwC partner Ussama Baggili once he began using it to produce decks and HTML deliverables. He told Anthropic that clients gravitated toward these deliverables, which clients could click through quickly and which "were no longer shelfware." What had started as 100% coding work shifted toward non-coding output that he said was actually more valuable for PwC's clients.